Dev, who maintains a small outbound sales team's tooling, has a spreadsheet of phone numbers to add to one of the team's campaign DNC lists and another set to take off it, and he wonders whether he must send one request per number. The Zoom Contact Center API, as listed in the Zoom plugin's rest-api reference, handles these numbers in batches on a single path:

```
GET    /contact_center/outbound_campaign/dnc_lists/{dncListId}/phones   listCampaignDncListPhones
POST   /contact_center/outbound_campaign/dnc_lists/{dncListId}/phones   batchCreateCampaignDncListPhones
DELETE /contact_center/outbound_campaign/dnc_lists/{dncListId}/phones   batchDeleteCampaignDncListPhone
```

POST batch creates phones on the list, DELETE batch deletes them, and GET shows what is there. The delete operation ID ends in singular `Phone`, unlike the other two.